**Computer use and isolation**

Computer use gives Claude direct control of a desktop environment, and it should always be run in an isolated environment. The reason is security. Isolation means Claude can interact with applications and websites without putting your personal data or your system security at risk. A typical way to achieve it is a Docker container running a desktop environment that is completely separated from your main system.